**Q: Are project files and project documents the same thing as far as Compliance API 404s go?**

No, they have separate errors. The project-document-not-found response, a 404 with type `not_found_error`, covers only text project documents, whose IDs look like `claude_proj_doc_...`. It tells you that the document ID doesn't exist or that the document has been deleted.

Project files are outside its scope. Their IDs start with `claude_proj_file_...`, and a missing one produces the file-not-found message `No file is found with the provided id.` instead. Check the ID prefix first so you know which error you are dealing with. For either kind, `GET /v1/compliance/apps/projects/{project_id}/attachments` lists what the project currently holds.